**How can I tell the Entra setup for Claude actually worked?**

Run two checks. If you enabled SCIM provisioning, which is available on Enterprise plans and eligible Console organizations, trigger a provisioning cycle in Microsoft Entra ID and confirm that people show up in Claude's admin settings. Without SCIM, skip that check. Then have a test user complete a single sign-on (SSO) login and verify that they land in your organization's workspace. Pick a test user who is assigned to the Claude application, since only assigned people and groups are allowed to use SSO.